**Taokeh and Its Claude Connector: An Overview**

Taokeh is accounting software built for small businesses in Malaysia. It covers double-entry books, invoicing, stock, payroll and SST. A connector for Taokeh, listed in the Claude marketplace, links Claude to one Taokeh company. Through that link Claude reads the company's live books and files drafts that a person then approves inside Taokeh. The listing states the principle in four words: "Nothing posts by itself."

The connector's work falls into two parts, reading and writing.

On the reading side, a user puts questions to Claude about the business. The subjects include sales, cash, who owes the business money, stock, expenses, payroll, and the profit and loss for any period. According to the Taokeh listing, the figures come straight from the ledger.

On the writing side, a user hands Claude a receipt or a supplier bill, and Claude files a pending draft in Taokeh, meaning an entry that is waiting for approval and has not been posted. Someone in the company compares the draft with the original document and approves it in Taokeh. That approval is the only thing that posts it.

The tool set reflects this arrangement. The Taokeh connector contains no tool that posts to the ledger, none that changes a posted document, none that deletes anything, and none that sends an email.